General availability for Claude Code, the coding tool from Anthropic that runs in a terminal and takes natural language commands, came in the same release that introduced Sonnet 4 and Opus 4. The changelog words the two items as "Claude Code is now generally available" and "Introducing Sonnet 4 and Opus 4 models". The version that carries both is 1.0.0.